**Q: The "weather report" in oncall-kit is off unless we ask for it, right? And what would we need if we did want it?**

Correct, it is opt-in. Anthropic's `oncall-setup` skill treats skipping this standing report as the default and as completely fine, since status stays available on demand. Before the team chooses, Claude shows the cost anchor from `templates/routines.md` and the cadence-guard design.

Opting in adds three things to `ONCALL.md`: the cadence targets, the report-page binding, and the mood tier-boundary table. That table holds two base signals and the human-set boundaries mapping each to `sunny`, `partly_cloudy`, `overcast` or `stormy`. The weather skill refuses to run without it.